**`null` in Claude Tag match fields**

`null` widens a match field of a domain entry, a Bundle's allow or block entry in the Claude Tag API (beta, Claude Enterprise only). Sent for `methods`, it matches every method; sent for `path_patterns`, every path. For `ports`, `null` matches every port but works only in a block entry, because an allow entry's `ports` must be a list.

```json
{
  "match": {
    "hosts": ["example.com"],
    "ports": null,
    "methods": null,
    "path_patterns": null
  },
  "action": {"type": "block"}
}
```